**How do I print the cost from Python?**

*I've got the Claude Agent SDK running in Python and would love to see roughly what each prompt costs while I develop. Which message do I look at?*

Look for `ResultMessage`. Loop over `query()` in an async function, wrap it in try/except, and print `total_cost_usd`:

```python
from claude_agent_sdk import query, ResultMessage
import asyncio


async def main():
    try:
        async for message in query(prompt="Summarize this project"):
            if isinstance(message, ResultMessage):
                print(message.total_cost_usd or 0)
    except Exception as error:
        print(f"Session ended with an error: {error}")


asyncio.run(main())
```

The `or 0` handles the field's optional type, and the except block catches the exception that a single-shot `query()` raises after an error result. Each printed value is the call's estimated running total, not billing data.